# Worked example: a brief focused on messaging and product

A marketer wants to compare two rivals, called Competitor A and Competitor B here, using the competitive-brief skill in the Marketing plugin of Anthropic's knowledge-work-plugins repository. The skill's purpose is to research competitors and deliver a structured comparison of positioning, messaging, content strategy and market presence, with content gaps, opportunities and threats.

**Narrowing the scope.** She selects two focus areas: messaging and positioning, and product and feature comparison. The other options were content and thought leadership strategy, recent announcements and news, pricing and packaging (if publicly available), and market presence and audience. Had she named no area, the skill would tell Claude to cover every one.

**Choosing where to look.** The skill's primary sources, meaning those that come straight from the competitor, are the website, the blog and resource center, social media profiles, product demos and free trials, webinars and events, press releases and the newsroom, and job postings. Demos and trials are listed for UX, features and onboarding experience, which suits her product question.

**Reading the profiles.** The profile template has six parts: company overview, messaging analysis, product/solution positioning, content strategy, strengths and weaknesses. Two of them answer her request most directly. Under messaging analysis she looks for Competitor A's main tagline or headline, its core value proposition, 3-5 messaging themes, its tone and voice, and its description of the problem it solves. Under product/solution positioning she looks for the category Competitor A assigns to its product, the features it stresses, its claimed differentiators, and its pricing approach if public. Competitor B's profile follows the same headings.